**An early hint that plugin files are too repetitive to scan**

Highly repetitive files can stop the content scan from accepting a plugin in a Claude Enterprise organization. Although marketplace validation in the Plugins API runs no scan, it estimates whether this is likely and flags the plugin with the warning `marketplace_sync_plugin_not_scannable`. Organizations with plugin scanning turned off see the flag too. The estimate does not catch every case, since a scan may finish as `errored` with no such warning beforehand.